Before forking a reference commerce agent, a developer may want the reasoning behind its architecture: the approach to evals, memory, and prompt caching, the harness-enforced safety, the treatment of UI components as tools, and the choice of one agent with skills. These ideas shape the shopping and merchant agents in the open-source Claude for commerce blueprint, and the rationale is laid out in the engineering post titled "A guide to the anatomy of effective commerce agents."